**Knowing which contractors still owe a W-9**

Before 1099s can be filed, a business needs to see whose taxpayer details it holds. Each payee flagged for a 1099 gets one of three statuses. If the ledger's vendor or contact record contains an EIN or SSN, the W-9 counts as on file. If no W-9 is held, the status is missing, and the form has to be collected ahead of filing. If the available data cannot settle the question, the status is unknown. This three-way check is a step in Anthropic's `tax-season-organizer` skill, part of the small-business plugin.